A Messages API reply with no content, exactly 2–3 tokens long, usually means that Claude judged the assistant turn to be finished, and it is reported as `stop_reason: "end_turn"`. It shows up especially after tool results. Check the message history for text blocks placed right after tool results, a pattern that leads Claude to end its turn. Also check whether a completed response was resent unchanged, since Claude stays done once it has determined that it's done.